Install a package, write a script, execute it: a request like that takes more than one shell step. Claude can send `pip install requests` first, then create `fetch_joke.py` with a heredoc that opens with `cat > fetch_joke.py << 'EOF'`, and finish with `python fetch_joke.py`. The sequence depends on state surviving from call to call, so that whatever an earlier step created is available to a later one. That persistent session, kept alive by your application, is what makes multistep automation possible with the bash tool (`bash_20250124`) on the Claude API.